**How the Claude Academy course on advanced MCP topics is organized**

The Model Context Protocol (MCP) is an open standard, and Claude Academy, at academy.claude.com, offers a course on it titled "Model Context Protocol: Advanced Topics". The course has 11 lessons and is arranged in three sections: "Core MCP features", "Transports and communication", and "Assessment and next steps".

The opening section, "Core MCP features", treats three topics: sampling, log and progress notifications, and roots. It follows a paired pattern in which every topic lesson is followed by a walkthrough lesson of its own. "Sampling" leads into "Sampling walkthrough", "Log and progress notifications" leads into "Notifications walkthrough", and "Roots" leads into "Roots walkthrough". The three pairs give this section six lessons.

The middle section, "Transports and communication", does not use that pairing. Its five lessons appear in this order:

1. JSON message types
2. The STDIO transport
3. The StreamableHTTP transport
4. StreamableHTTP in depth
5. State and the StreamableHTTP transport

Two transports are named in these titles. STDIO appears in one of them, while StreamableHTTP appears in three consecutive titles, the last of which concerns state. The six lessons on core features and the five on transports and communication add up to the 11 lessons of the course, and "Assessment and next steps" comes after them as the closing section.